**FAQ: declaring metrics for a hillclimb eval report**

These answers apply to the `hillclimb/v2` schema from the claude-api skill's eval tooling. An adapter reads a run directory and produces `state.json`, and a renderer turns that file into `report.html`.

*What does one metric entry contain?*
Its shape is `{ id, label?, kind, scale?, better? }`. The `id` is required, because it is the key under which the metric's value is stored in `scores{}`.

*Do I have to supply a display name?*
No. A metric without a `label` is shown under its `id`. When you do write one, stay at 14 characters or fewer. The legend is narrow and cuts longer text off with an ellipsis, so `"Citation accuracy"` (17 characters) is better written as `"Citations"`.

*My grader scores from 0 to 5. Is the default fine?*
It is not. `scale` is the upper bound of the raw score range. Left out, it is 1 for `binary` metrics and 10 for `float` and `judge` metrics. Any other range, such as 5 or 100, needs an explicit value.

*Can I set all this without writing an adapter?*
Yes. When `.claude/hillclimb/<flow>/_state.json` contains `metrics` or `perf_fields` (the runtime columns), the built-in adapter passes them through. Writing that file is the way to override the report's columns:

```json
{
  "metrics": [
    { "id": "citation_accuracy", "label": "Citations", "kind": "judge", "scale": 5 }
  ]
}
```

*And if that file has no `metrics`?*
The built-in adapter infers them from the union of `grade` keys.